A backend developer at a hardware store has two questions in one afternoon. Where should he write a new rule for the shop's assistant, given several possible places? And how can he tell whether his requests are being served from the prompt cache?

Two skills in commerce-builder, the Claude Code plugin from the anthropics/commerce-agents repository, answer these. `commerce-architecture` holds rules for one model per conversation, for the backend interface, and for which layer a rule belongs in, the layers being the tool description, the prompt and the skill. That settles where to look for his first question. `commerce-prompt-caching` holds rules for keeping the static prompt and tool list byte-stable, and for checking that requests hit the cache, which is his second question. Each skill loads in Claude Code when the conversation matches its description, so he can simply raise either topic.